No authentication header appears anywhere in `generated.tf`, and the on-call engineer for a food-delivery dispute assistant worries that the import wiped the API key for his observability platform. He also needs to rotate that key next week.

Nothing was lost. An `anthropic_beta_telemetry_destination` imported with the Anthropic Terraform provider keeps the request headers it sends to the observability platform, including a header such as that platform's API key. The generated configuration lacks `headers_wo`, the write-only argument for those headers, only because the API never returns header values.

To bring the headers under Terraform's management, he sets two arguments on the destination in the same apply: `headers_wo` with the headers, and a new `headers_wo_version`. The variable supplying the key should be declared with `ephemeral = true`, since a saved plan records the value of every variable that isn't ephemeral.